A finance director asks legal for a figure: if this vendor fails us, what is the most we can recover? The deal summary says only "12-month cap", and nobody can turn that into dollars.

The phrase leaves open the cap base, the fees against which the limit is measured. Anthropic's claude-for-legal repository addresses this in the vendor-agreement-review skill of its commercial-legal plugin, which lists five possible meanings:

- fees paid in the 12 months preceding the claim
- fees payable in the current 12-month period
- fees over the last 12 months of usage
- fees under the current order form
- total fees ever paid

According to the skill, these can differ by an order of magnitude, so Claude is told to quote the contract's language verbatim. Unclear wording gets this flag: "Cap base is ambiguous — `[the quoted language]` — could mean [X] or [Y]. Confirm before signing."